The grow-pipeline skill, part of Anthropic's small-business plugin in the GitHub repository anthropics/knowledge-work-plugins, chains market research, prospect listing, outreach writing and CRM logging for a business owner. It lists approval gates that must hold throughout a run. Outreach does not send until the owner explicitly approves the batch, and the messages remain drafts until that happens. Nothing is written to the CRM without the owner's yes, and no deal is created unprompted.